An infrastructure developer at a fintech startup keeps all cloud resources defined in code and wanted the gateway provisioned the same way. The Claude Gateway on Google Cloud example, in `examples/gateway/gcp` of the anthropics/claude-code repository, includes a `terraform/` directory that provisions the full architecture. That architecture consists of Cloud Run or GKE, Cloud SQL for PostgreSQL, Secret Manager, and service-account auth to Agent Platform (formerly Vertex AI).

One detail affected his plan: the directory uses a two-pass apply, so provisioning takes two passes rather than a single one. The procedure is described in `terraform/README.md`, and he read that file before running anything. He also treated the Terraform files as something to adapt to his environment, because the example is a working example rather than a supported production deployment.